**I'm shipping a library that sends PDF links to the Claude API using each customer's own organization. Is there an org setting that could break it?**

There is. An organization admin can turn off PDFs by URL in the Claude Console. After that, any request from the organization that references a PDF by URL fails with the error code `organization_media_urls_disabled`.

Have your library recognize that code and switch to a different source for the `document` block. Two alternatives exist: send the PDF as base64-encoded data in the request, or upload it through the Files API and reference it by `file_id`. Base64 suits a file you have locally, while `file_id` suits a PDF that is large or used repeatedly.